**Token and cache counts for one sampling iteration**

For a single sampling iteration, the Claude beta Messages API reports the input tokens used (`input_tokens`), the output tokens used (`output_tokens`), the input tokens used to create the cache entry (`cache_creation_input_tokens`) and the input tokens read from the cache (`cache_read_input_tokens`). The two cache counts have a default of 0. Two more fields may be null: `cache_creation`, which splits cached tokens by TTL, and `model`. This entry has the type `"message"` and is a `BetaMessageIterationUsage`. The token counts below are illustrative:

```json
{
  "type": "message",
  "cache_creation": null,
  "cache_creation_input_tokens": 0,
  "cache_read_input_tokens": 0,
  "input_tokens": 1200,
  "model": null,
  "output_tokens": 300
}
```